After adding backup models to a live interview-practice app, a developer deletes her handling for declined replies, reasoning that another model will always step in. The app streams its text to the browser, and a tester soon reports a turn that ended in a refusal with no handover.

The app uses client-side fallback, the beta SDK middleware that resends a refused Messages API request to the next model in a list. It supports streaming by adding the fallback model's events to the open stream, but some refusals aren't retried in a stream. Streaming code therefore still has to check the stop reason, which says why the response ended.

In her Python code, the loop over `stream.text_stream` from `client.beta.messages.stream` stays unchanged. She restores the stop reason check before treating a turn as answered. A refusal also comes back whenever every listed model declines.